`openTelemetry: false` is the constructor setting that turns OpenTelemetry off for an Anthropic TypeScript SDK client. The `openTelemetry` option otherwise takes an object of tracing settings; the boolean `false` takes the place of that object. Because the value is passed to `new Anthropic(...)`, it applies to the one client being created.

```typescript
import Anthropic from "@anthropic-ai/sdk";

const quietClient = new Anthropic({ openTelemetry: false });
```